Renaming an API field used by both a mobile app and a server touches two repositories, and one Claude Managed Agents (beta) session can hold them both. The selection is permanent for that session, though: if a third repo turns out to be involved, or one should be dropped, the fix is to create a new session. Each repository is declared at creation as its own `github_repository` entry in the `resources` array.